**Q: Working on the agents-md mod from the anthropics/claude-code repo. Where's the entry point, how do I test it, and which settings key applies?**

The agents-md mod, the Claude Code plugin that reads `AGENTS.md` as project instructions, has its module in `hooks/register.ts`. Its `tests/` folder runs under `claude plugin test <this folder>`, where the folder is the mod's own.

To run it from its source folder, use:

```
claude --plugin-dir mods/agents-md
```

The settings key changes in that case. As a built-in, the plugin's entry under `pluginConfigs` is keyed `"agents-md@builtin"`. Run from the folder, the same entry is keyed `"agents-md"`.